**Looking for sessions to clean up**

After a test run of a wedding-planning assistant that checks florists' order forms, a developer wants to close the browser sessions and delete the downloaded price sheets. He goes looking for them on Anthropic's side and finds nothing.

They are on his own machines. The browser use tool (`browser_toolset_20260801`) is client-side: Claude issues calls such as `navigate` and `read_page`, and his application executes them with its own browser automation. Anthropic does not run browser actions, and it does not retain page content beyond standard API handling. The session, downloads and uploaded files stay in his environment.

Screenshots, page text and tab state that he returns to Claude are API request content. They follow the standard retention policy, or a zero data retention (ZDR) arrangement where one exists. The tool is ZDR eligible, with restrictions for Covered Models.